**Claude's responses** and **Tool inputs** are two **Content capture** checkboxes in Cowork monitoring, which exports OpenTelemetry events on Team and Enterprise plans. **Claude's responses** adds model response text to events, and its matching category in the per-device `otlpContentCapture` key is `assistantResponses`. **Tool inputs** adds the `toolDetails` content, such as the arguments a tool was called with, and its matching category is named `toolDetails`.